A speechwriting app has one agent draft each keynote. The developer wants another model's judgment on the outline before drafting starts and on the finished text, and currently does this by pausing the session and making separate calls by hand.

An advisor in Claude Managed Agents multiagent orchestration (beta) covers this. The session's primary thread consults an advisor model mid-turn, for guidance such as planning an approach or reviewing work, and then carries on writing the speech itself.

Three conditions shape the design. Consultations are billed at the advisor model's rates, so cost estimates must use those. Only the primary thread can consult the advisor, so a subagent that researches quotations in its own thread has no access. Advisor models are also not available on Amazon Bedrock, where the `multiagent` block takes only the `coordinator` type.